**Q: Am I right that the Pitch Agent uses a checkmark for in-scope items and a cross for out-of-scope ones?**

That matches the bullet symbol guidelines in `formatting-standards.md`, the reference file of the Pitch Agent's pitch-deck skill in Anthropic's anthropics/financial-services repository. The ✓ (checkmark) marks included or positive items, meaning those within scope or features present. The × (cross) marks excluded or negative items, meaning those outside scope or features absent. Three other symbols round out the set: • for neutral lists such as general enumeration and commentary, 1. 2. 3. for process steps and rankings, and ‣ or – for sub-bullets under main bullets. Symbol usage is to be adapted to match the template's existing conventions.